A veterinary clinic chain's proxy identifies models by numeric codes such as `0042`, while the appointment-scheduling agents refer to models by their usual IDs. The developer searched for an environment variable that translates one into the other and found none.

On a self-hosted Claude Managed Agents server with `inference.provider: gateway`, the translation lives in `inference.gateway.model_map`. It maps each model ID that agents can name to the ID that the gateway (the proxy) expects. The map is required, has no default, and can be set only in the YAML settings file: `compose.config.yaml` on Docker Compose, or the `server.config` Helm value on Kubernetes.

Quote every value, as for `inference.headers`. For that setting, the server refuses to start on an unquoted value that YAML doesn't read as text, such as `true` or `0042`.

```yaml
inference:
  gateway:
    model_map:
      "<model-id-agents-name>": "0042"
```